Commuters use a journaling app on trains, and its Python client streams writing prompts from the Claude API. The developer handles error events, the errors that the API sends inside a running stream, and considers streaming covered. Crash reports from tunnels say otherwise.

A stream can fail in two more ways. First, the request can fail before the stream starts. The SDK then raises the ordinary errors by code, HTTP status or connection failure, such as `anthropic.EnforcedSpendLimitReachedError`, `anthropic.RateLimitError` and `anthropic.APIConnectionError`, so those branches belong around streamed calls too.

Second, the connection can drop in the middle of the stream, which is what a tunnel causes. No error event arrives in that case, and the usual `anthropic.APIConnectionError` branch might not catch the error. The developer needs to check the SDK's error types to learn what does catch it and add handling for it.